"Did it remove half of it?" asks the operations lead at a drone photography business after a Claude project removal fails with a message about sessions.

For a project in the new projects experience, the Claude Compliance API's `DELETE /v1/compliance/apps/projects/{project_id}` can return a 409 saying the project "was not deleted as it has sessions attached to it that this API cannot delete." The refused request removed nothing. Sessions deleted by an earlier request for the same project do stay deleted, so the project may already hold less than it once did.

Any of three conditions triggers the error:

1. The project contains a session this endpoint cannot delete, such as a thread connected to the owner's computer, or a thread session that another user owns or started.
2. A chat is connected to the owner's computer.
3. The project has more than 5,000 sessions.